**Usage that isn't attributed to any customer profile**

Some usage can't be found under a customer's profile in a grouped report: either it named no profile, or it's metered outside requests, as code execution container time is. A back end for a Linked billing app in the Claude Platform OAuth beta still sees that usage when it groups Usage and Cost Analytics API results by profile. It's reported in the row whose `user_profile_id` is null.